# Design note: permission defaults for a team's Claude Code alias

**Goal.** Developers want fewer permission prompts during routine work in Claude Code, along with standing access to a shared library directory.

**Decision 1: pre-approve specific tools.** The alias uses `--allowedTools` (also spelled `--allowed-tools`), which takes patterns in permission rule syntax:

```bash
claude --allowedTools "Bash(npm test)" "Read"
```

Tools listed there execute without asking. There are exceptions, such as reads from network paths. Naming one of the task-tracking tools in the list has a side effect: Claude Code also opts the session in. The flag doesn't take other tools away, and anyone who wants to restrict the set of available tools should use `--tools`.

**Decision 2: leave out `--allow-dangerously-skip-permissions`.** One proposal was this command:

```bash
claude --permission-mode default --allow-dangerously-skip-permissions
```

The flag doesn't start the session in `bypassPermissions`, the mode that skips permission prompts. It adds that mode to the cycle reached with `Shift+Tab`. The addition matters even if nobody switches to it. In an interactive terminal session where `bypassPermissions` is part of the cycle, most edits and commands that Claude attempts in plan mode can run with no prompt, before the plan is approved. The team wants to approve plans before changes happen, so the flag stays out of the alias.

**Decision 3: keep the shared directory in settings.** Passing `--add-dir` on each launch would give Claude read and edit access to the library folder. Because the need is permanent, the folder goes in `permissions.additionalDirectories` in settings, which persists additional directories across sessions.